A team lead has just hired two junior analysts and finds that only her most senior colleague can make sense of a tool's findings. Stairwell, a cybersecurity company, once had that problem with its own output. "We used to produce a list of results that only an expert in security with 20 years of experience could understand," said Ben Smith, Stairwell's VP of Engineering, adding that anyone else "would need training and time to digest." Anthropic's case study says Claude now helps summarize that technical data into clear insights any security professional can act on. Smith stated the aim this way: "It's not about saving time but making the tool accessible to a wider audience."